**Identifying a file uploaded through Office agents**

To trace an uploaded file in Office agents telemetry, start from its original name, recorded as `file.upload.filename` and delivered unredacted as user-generated content. The identifier from the Anthropic Files API is kept in `file.upload.file_id`. Size and MIME type appear in `file.upload.size_bytes` and `file.upload.mime_type`, and the boolean `file.upload.success` gives the outcome. These attributes belong to the `file.upload` span sent to a custom OpenTelemetry collector. That span requires a Claude.ai account sign-in and doesn't exist on direct-provider deployments (Bedrock, Vertex AI, gateway).